**monday.com on changing the mental model**

monday.com's team found during its agent-first rebuild that the mental model was harder to change than the technology. Its explanation is that people naturally want to protect quality and keep improving what already works. Teams had to move from asking "how do we responsibly improve the current product?" to asking "how do we responsibly rebuild it for a different future?", and that shift took longer than the technical work. Anthropic published the lesson on August 20, 2026.